**How should I lay out a rubric for a Claude Managed Agents outcome, and is having one even mandatory?**

It is mandatory: an outcome in Claude Managed Agents (beta) cannot be defined without a rubric. The rubric is a markdown document that describes per-criterion scoring for the grader, which evaluates the agent's artifact. One working layout puts bulleted criteria under topic headings. A rubric for a DCF model uses five headings, shown here with one criterion each:

```markdown
# DCF Model Rubric

## Revenue Projections
- Projects revenue for at least 5 years forward

## Cost Structure
- COGS and operating expenses are modeled separately

## Discount Rate
- Beta, risk-free rate, and equity risk premium are sourced or justified

## Terminal Value
- Uses either perpetuity growth or exit multiple method (stated which)

## Output Quality
- Key assumptions are on a separate "Assumptions" sheet
```